Some end customers have a Claude organization of their own, and you may want the requests you make for such a customer to be billed to that organization. Those requests are identified by the customer's user profile, whose `uprof_` ID you send with each one. The Claude Platform feature for directing the charges this way is called linked billing.